Grammar state in structured outputs resets between sections of a response. The grammar is what the Claude API compiles from a request's JSON schema, and because its state resets, Claude's thinking stays free of the schema. This describes Claude Mythos Preview and every model with a version number of 5.5 or lower, for example Claude Haiku 5.5 and Claude Fable 5.2.